**Q: I pressed Enter on the classifier charge notice in Claude Code, yet auto mode still makes me approve actions behind our gateway. It offered accept edits mode. Should I just take that?**

Know the tradeoff before you accept: accept edits mode has no safety check.

Pressing **Enter** acknowledges the "this session isn't eligible" notice, but it doesn't stop the approval prompts. Those appear because the server's auto mode checks aren't reaching your session and the API has stopped accepting Claude Code's fallback classifier requests.

To end the prompts on v2.1.337 or later, have the gateway pass the server's checks through, remove `CLAUDE_CODE_AUTO_MODE_SERVER=0` if set and `CLAUDE_CODE_DISABLE_EXPERIMENTAL_BETAS=1` if the gateway doesn't need it, then restart Claude Code.